**Q: Top-level shape of a FHIR search response?**

In the pagination reference of the fhir-developer skill, part of Anthropic's Claude for Healthcare plugin, a search response is a resource with `"resourceType": "Bundle"` and `"type": "searchset"`. It carries three further fields: `total`, a count; `link`, an array of objects that each have a `relation` and a `url`; and `entry`, an array holding the results.

```json
{
  "resourceType": "Bundle",
  "type": "searchset",
  "total": 150,
  "link": [
    {
      "relation": "self",
      "url": "https://fhir.example.org/Patient?name=Smith&_count=10"
    }
  ],
  "entry": [
    {
      "fullUrl": "https://fhir.example.org/Patient/123",
      "resource": { "resourceType": "Patient", "id": "123" },
      "search": { "mode": "match" }
    }
  ]
}
```

Here `total` is 150 while the `self` URL asks for 10 results per page with `_count=10`.